The listener certificate and key are PEM files for the listener of Claude Code's self-hosted Agent Proxy, where runners and sessions connect. The certificate is signed by the serving CA (certificate authority), allows `serverAuth`, and contains every address that runners connect to as a `DNS:` or `IP:` entry in its subject alternative names. The serving CA's own certificate is a CA (`basicConstraints=critical,CA:TRUE`) that allows certificate signing. A listener on a loopback IP address, or behind a TLS terminator, doesn't need these files.